**Q: I've signed plenty of JWTs before. What fields go in the token payload for a Zoom Video SDK UI Toolkit session, and how long does it last?**

The example server-side token endpoint in the partner-built Zoom plugin for Claude builds a payload with six fields:

```typescript
const payload = {
  app_key: process.env.ZOOM_VIDEO_SDK_KEY,
  role_type: role, // 0 = participant, 1 = host
  tpc: sessionName,
  version: 1,
  iat: Math.floor(Date.now() / 1000),
  exp: Math.floor(Date.now() / 1000) + 7200 // 2 hours
};
```

Here `app_key` comes from the `ZOOM_VIDEO_SDK_KEY` environment variable, `role_type` carries the user's role, and `tpc` holds the session name. The `version` field is 1. The `iat` value is the current time in seconds, and `exp` adds 7200 seconds to it, so the example's token expires after 2 hours.